Scanning skills, checking and managing entries in a trust registry, weighing runtime actions against policy and simulating Web3 transactions are four security jobs that one Claude marketplace plugin groups together. Each is offered through tools that use MCP, the Model Context Protocol. According to its listing, the AI-agent security framework that exposes these tools is GoPlus AgentGuard.